Checking chart ticks, opening diff drawers, clicking through the Transcripts tab and inspecting the Eval table are verification steps for the claude-api skill's full eval viewer. One kind of `report.html` does not call for them. Its review is limited to the header, where the numbers of variants and cases should be as expected, and to the per-variant columns, which should all be filled with numbers. This shorter list applies to the lite report, the output of `build-report-lite.mjs`.